`zoomapps-sample-js` and `zoomapps-advancedsample-react` are the two official Zoom sample repositories that the zoom-apps-sdk skill, in the partner-built Zoom plugin, marks as Active. `zoomapps-sample-js` is a Hello World app in vanilla JS, last updated Dec 2025, on Zoom Apps SDK version ^0.16.26. `zoomapps-advancedsample-react` is an advanced sample built with React and Redis, last updated Oct 2025, on SDK version 0.16.0. Both live under github.com/zoom.